Half an essay has arrived from a Claude 4.5 or earlier model when the Messages API stream fails. The client saves that half, places it at the start of a new assistant message in a fresh request, and streams what follows. With Claude 4.6 or later, the client would send the saved half in a user message that tells the model to continue. Only text can be picked up midway, not tool use or thinking blocks, and partial output from structured outputs or strict tools must be thrown away and the request resent. This is the capture-and-resume strategy.